**What happens to an unusual plugin `version` string in Claude Enterprise**

Uploading a plugin that declares `"latest"` as its `version` is not rejected for that reason, because the Claude Enterprise Plugins API never refuses an upload over its version string. The API reports `null` instead, since the text does not begin with a digit. Strings longer than 64 characters, strings containing anything besides ASCII letters, digits, `.`, `+`, and `-`, and unrecorded versions also come back as `null`. A declared `"v1.4.0"` is returned as `"1.4.0"`, with a single leading `v` or `V` stripped. The same value can occur more than once in this field, `manifest_version`.